# Troubleshooting waits and pauses in a Claude async tool loop

These entries describe Anthropic's Python example loop for async tools on the Claude Messages API, which needs a model that supports async tools. Slow calls run in the background, and their final outcomes are sent as *late results*. Claude can call the `wait` tool (type `wait_20261101`), and the loop can *hold* that call by delaying its answer.

**The program keeps going after Claude ended its turn.** This is expected while a call is running. The loop stores the response, waits up to 30 minutes (`MAX_IDLE_SECONDS = 1800`) for a running call to finish, and sends the late results. It ends if nothing finishes in that time. With no call running, the end of the turn ends the loop.

**A `wait` call was answered with no pause.** There are two designed causes. Either no call was running, or the response also called another tool. In the second case all calls are answered right away, since a hold would postpone that tool's first result. The time limit is 0 unless every call in the response is `wait`.

**A hold ended before 600 seconds with nothing finished.** Look at the wait call's input. The limit begins at `MAX_WAIT_SECONDS`, which is the tool's `max_wait_seconds` (600 in the example), and drops to the lowest integer `timeout_seconds` among the wait calls.

**A response is missing from `messages`.** If it had no content blocks, the loop omitted it on purpose and continued. No assistant message then follows the last results, so the next results merge into that existing `user` message. The same merge happens when the loop stops before storing a response, after an error or after a response that stopped early.